**The `resource` parameter in an MCP ID-JAG request**

`resource` holds the resource identifier of the MCP Server when a Model Context Protocol (MCP) client requests an ID-JAG (Identity Assertion JWT Authorization Grant) from the enterprise identity provider under Enterprise-Managed Authorization. The parameter is optional. Including it makes the access token issued for the ID-JAG audience-restricted to that MCP Server. Leaving it out hands the outcome to the authorization server, which can, for example, use a default resource or reject the request with an `invalid_target` error (RFC 8707).